`test-fixtures/corpus/threads/INC-2037.md` is a file in Anthropic's anthropics/oncall-kit GitHub repository, a reference kit for putting Claude in a team's incident channel. The file is a test fixture, meaning sample data for testing, and its heading says so: "INC-2037 — 2026-06-01 (FICTIONAL — test fixture)". It reads as a short chat thread. A bot reports that `deploy-error-rate` is firing, and an engineer named Kai Chen posts a first guess, investigation steps, a root cause, a fix and a resolution. The incident, the engineer and every detail in the thread are made up.